**`nil?: true` with `ArrayOf[...]` and `HashOf[...]`**

`nil?: true` is the Anthropic Ruby SDK option that makes a schema value accept `nil`. Besides being added to a `required` or `optional` field of an `Anthropic::BaseModel`, it works with the `ArrayOf[...]` and `HashOf[...]` types. In that form the option is written inside the square brackets, after the type.

```ruby
Anthropic::ArrayOf[String, nil?: true]
```